The **Source** step of a plugin submission to Anthropic's directory tells the developer portal where the plugin lives. **Repository** accepts the GitHub repository's URL or `owner/repo`, and pasting a link to a folder on a branch makes the portal fill in the path and branch. **Plugin path (optional)** names the folder that holds `.claude-plugin/plugin.json`, for a plugin that isn't at the repository root.